Watching an orchestrator hand work to its workers while a Managed Agents multiagent session is still running takes only the session event stream, which the Python SDK exposes in beta as `client.beta.sessions.events.stream`. A thread is a separate context within the session, with the orchestrator on the primary thread and workers on child threads. The three events that trace the delegation are `thread_created`, `thread_message_sent` and `thread_message_received`.